A university library's catalog assistant depends on an MCP tunnel in Claude Enterprise, installed with Helm. The administrator has put a fresh credential into a newly made Kubernetes Secret, but the running pods still use the earlier one. She wants to move them over with a way back if something breaks.

The Helm value `tunnel.connectTokenSecret` names the Secret holding the connect token. For a Secret she created herself, the switch goes like this:

1. Record the old name from `tunnel.connectTokenSecret` in `values.yaml`.
2. Set the new Secret's name there and apply the change.
3. Wait until no old pod is left and each new pod is Ready, which means connected to Anthropic.

Should the new pods fail to become Ready, she keeps the old token active, sets the recorded name again, and applies that change.